Each `web_search_result` item from the Claude API's web search tool has a `type` plus four fields. `url` gives the address of the source page and `title` gives its title. `page_age` states when the site was last updated. `encrypted_content` is encrypted data that you must pass back in multi-turn conversations.

```json
{
  "type": "web_search_result",
  "url": "https://en.wikipedia.org/wiki/Claude_Shannon",
  "title": "Claude Shannon - Wikipedia",
  "encrypted_content": "EqgfCioIARgBIiQ3YTAwMjY1Mi1mZjM5LTQ1NGUtODgxNC1kNjNjNTk1ZWI3Y...",
  "page_age": "April 30, 2025"
}
```